**How to personalize Claude Code for every project on your machine**

Configuration under `~/.claude/` in your home directory applies to you in all projects on the machine. These steps set colors, working style and shortcuts there.

1. **Create a color theme.** Run `/theme` in a session, or write a `.json` file in `~/.claude/themes/` by hand. Each file defines one custom theme: a built-in `base` preset plus an `overrides` map of color tokens. When you select the theme, Claude Code stores `custom:<slug>` as your theme preference.

2. **Write an output style.** An output style is a set of instructions that adjusts how Claude works. Add one Markdown file per style to `~/.claude/output-styles/`. Styles suit uses beyond coding, and they can add a teaching mode or a review mode.

3. **Restart Claude Code.** The terminal reads styles at startup, so a new or edited style needs a restart.

4. **Select the style.** Run `/output-style` or `/config` in a session, or set the `outputStyle` key in settings. All three work for built-in and custom styles. If the current project defines a style with the same name as yours, Claude Code uses the project's style.

5. **Add reusable prompts.** Put personal skills, each a folder with a `SKILL.md` file, in `~/.claude/skills/`. Put single-file commands in `~/.claude/commands/`. The formats match the project directories `.claude/skills/` and `.claude/commands/`. Type `/skill-name` or `/command-name` to run one; Claude can also invoke it when it matches the task to that skill or command.